Stating how a Claude Tag Bundle credential authenticates, along with its secret, means choosing among four types. Bearer authentication uses `BetaClaudeTagBundleCredentialBearerAuthParam`, basic authentication uses `BetaClaudeTagBundleCredentialBasicAuthParam`, a GCP service account key uses `BetaClaudeTagBundleCredentialGCPServiceAccountKeyAuthParam`, and OAuth2 JWT bearer authentication uses `BetaClaudeTagBundleCredentialOAuth2JWTBearerAuthParam`. Anthropic's beta organization API names this choice of four `BetaClaudeTagBundleCredentialAuthParam`.